For years a legal operations specialist has kept a spreadsheet of the agencies his team follows, and he would rather not recite it line by line to a new tool. With the Regulatory Counsel plugin in Anthropic's claude-for-legal repository, he doesn't need to.

Before the watchlist questions, `/regulatory-legal:cold-start-interview` asks whether he already has a watchlist, a regulatory-tracking spreadsheet or a prior gap-analysis memo. He can paste the contents or share a file path, and Claude extracts the regulators and the materiality criteria (what counts as important enough to flag) rather than making him list them again.

A user with no such document says "no" and gets the questions one at a time: which regulators, why each one, and whether there are any the user is not watching but maybe should be.